**I'm rendering local session transcripts from the Compliance API in a viewer. Which parts aren't the real conversation?**

Two items in a local transcript, meaning one from a session on a user's machine, are stand-ins for omitted material. A placeholder `text` block sits where an image or other binary content was removed. A marker message takes the place of the system prompt, which the Compliance API doesn't include for local sessions. Your viewer can label both as omissions so that readers don't mistake them for original text.

Citation metadata on `text` blocks is also left out of local transcripts, so the viewer has no citation data to display for them.